A flat with a lift in Madrid's Malasaña area for under €1,000 a month, a motorcycle garage in Lisbon, and a room in Florence with a private bathroom and terrace are three things a user could ask Claude to look for. They span three cities and three kinds of property, with conditions such as neighbourhood, monthly price and amenities. These are the sample requests offered on the Claude marketplace page for idealista, the property service that connects to Claude.